**End-customer list, user profiles and Legacy ZDR: preparation items**

Three preparation items feed Claude Platform's check of which end customers (your own customers) are eligible for zero data retention (ZDR). The end-customer list gives each company's legal name and primary domain. User profiles are needed for every end customer you intend to mark. Legacy ZDR is required only when you separate traffic by workspace. Accepted terms and credentials are also among the prerequisites.